Once the charts are built, Lena, who keeps the books for a small wholesale company, wants to know what she will be handed and how she will refresh it next month. The final step of the `/build-dashboard` skill, in the Data Analyst plugin (`data`) of Anthropic's anthropics/knowledge-work-plugins repository, answers both. The skill tells Claude to save the dashboard as an HTML file with a descriptive name, for example `sales_dashboard.html`. Claude then opens it in the user's default browser and confirms that it renders correctly. Last, it provides instructions for updating the data or customizing the dashboard. Lena ends the session with a clearly named file, already displayed in her browser, and directions for replacing the figures when the new month closes.